**Compaction at a token threshold on a message thread**

Compaction at a token threshold has the API write a summary once a conversation reaches a set number of tokens. Message threads (beta, `message-threads-2026-08-12`), which keep a conversation on the server between requests, support it through one form of the `compact_20260112` edit. The platforms are the Claude API, Claude Platform on AWS, and Claude in Microsoft Foundry. The related feature, compaction on demand, can't be used with threads.